At a mountaintop observatory, a small air-gapped Kubernetes cluster runs a tool that turns telescope logs into nightly summaries with the Claude API. The staff programmer wants to stop storing an API key there, but the cluster's signing keys are not published anywhere on the internet.

Workload Identity Federation, which trades an identity provider's signed JWT for a short-lived Anthropic token, can still work. He needs three things. First, he must hold the admin role in the Anthropic organization. Second, he needs an identity provider that supports OpenID Connect (OIDC) and has a reachable JWKS endpoint, meaning the public keys Anthropic uses to check JWT signatures. An air-gapped cluster can supply a JWKS document to paste instead, which corresponds to the issuer's `inline` mode. Third, the summary tool itself must be able to obtain an identity token from that provider.